A frontend developer extending a finance chat demo starts seeing `instanceof` errors that mention Observable, in code he never touched.

In the copilot-kit-ag-ui quickstart from anthropics/claude-quickstarts, these errors are caused by duplicate copies of `rxjs`, the library that supplies observables. The AG-UI client, which speaks the protocol linking the agent to the chat, and the CopilotKit runtime exchange RxJS observables, and two copies in the dependency tree can break `instanceof` checks. For that reason the project's `package.json` pins one `rxjs` version through `overrides`, so the whole workspace shares a single copy.

The fix is to reinstall from the workspace root, the `managed-agents/copilot-kit-ag-ui` directory, so that the `overrides` pin applies:

```sh
npm install
```